`distinct_session_connector_used_count` in Claude Enterprise Analytics API connector usage can leave out many Cowork cloud sessions on any date, in both `cowork_metrics` and `chat_cowork_unified_metrics.sessions`. Three other fields can be low regardless of date under customer-managed encryption keys or some other data-handling restrictions: `distinct_connectors_used_count` in user activity, and `distinct_user_count` and `unclassified_call_count` in connector usage. The Anthropic account team can confirm whether a restriction applies to an organization.